**Questions from administrators about Claude Tag read-only mode**

*What does the mode do?*
It is an organization setting that limits manual changes to Claude Tag in claude.ai and Slack. Its purpose is to make a pipeline the main source of settings. "Pipeline" here means the scripts or Terraform configuration that call the Claude Tag API, a beta API available only to Claude Enterprise organizations.

*Does it block every manual change?*
No. It stops most of them, and there are exceptions.

*Which actions are refused?*
Apart from those exceptions, claude.ai and Slack reject a person's attempt to:

- switch Claude on or off
- alter other setting values, for example the instructions or the model
- attach or detach a Claude Tag Bundle
- set up or remove a channel in claude.ai's administrative settings
- disconnect a Slack workspace in claude.ai

*I'm an organization owner. Am I exempt?*
You aren't. Owners meet the same refusals as anyone else while the mode is on.

*What is a Bundle, and can my team still work on one?*
A Claude Tag Bundle gives Claude access to things such as repositories. Attaching and detaching Bundles is refused, but editing what a Bundle holds is one of the exceptions, so people can continue to do that.

*The switch says "API / Terraform read-only mode". Will our Terraform runs stop being able to write?*
They won't. The label notwithstanding, the mode limits people. It puts no limit on Terraform or on the Claude Tag API.